**Remove: deleting a custom connector from your own Claude account**

**Remove** takes a custom connector (a remote MCP server added by URL) off your own Claude account on the Free, Pro, Max, and Ultra plans. Go to your connectors page at claude.ai/customize/connectors/yours, select the connector, open its three-dot menu, select **Remove**, and confirm. Team and Enterprise plans work differently, with removal done in **Organization settings > Connectors**.